**Active profile (Claude Code)**

The active profile is the Anthropic profile set by the `active_config` file in the Anthropic configuration directory, or a profile named `default`. Claude Code checks it last, after `ANTHROPIC_PROFILE` and the federation variables. Its rank against a claude.ai login depends on its auth mode: an `oidc_federation` active profile ranks above the login, while a `user_oauth` active profile ranks below a claude.ai login that still works. Active profiles aren't read in bare mode, Claude Desktop or cloud sessions.